Priya runs operations tooling at a logistics firm. Every morning she copies shipment statuses out of an internal web service and pastes them into a conversation with Claude so it can draft updates for the dispatch team. The copying is tedious, and the data is stale within an hour.

What she needs is an MCP server. MCP, the Model Context Protocol, is an open-source standard, and an MCP server can connect Claude to any API that you have access to. Priya already has access to the shipment service's API, which is the condition that matters. If she or a developer on her team builds an MCP server for that API, Claude can use the service itself, and she no longer has to paste results in by hand. Claude Academy's course at academy.claude.com/courses/build-an-mcp-server shows how to build such a server for an existing API.